Justin Norden, MD and co-founder of Qualified Health, is among the customers quoted on Anthropic's healthcare solutions page for Claude. His statement has two sentences: "Safety is non-negotiable in healthcare. Anthropic has been a clear leader in building models with strong safety foundations." The assessment of Anthropic as a clear leader is Norden's own view.